Arjun builds software for a language school whose teachers want each lesson saved as a video file on their own PC. He needs to handle asking for permission, know what is encoding the file, and pick a layout.

The zoom-meeting-sdk-windows skill, which ships in the partner-built Zoom plugin in Anthropic's knowledge-work-plugins GitHub repository, routes this need to its Local Recording Guide at `examples/local-recording.md`. The guide covers local MP4 recording with the Zoom Windows Meeting SDK.

Its three topics match Arjun's list. The first is the permission request workflow. The second is monitoring of the encoder, a program named `zTscoder.exe`. The third is the choice of gallery view versus active speaker. It is the one document that the skill lists under "I want to record meetings."